**`ANTHROPIC_PROFILE=customer` and the variables around it**

`ANTHROPIC_PROFILE`, set to `customer`, selects the configuration profile in a sandbox where an agent works for one Linked billing customer (Claude Platform OAuth, a Beta Service). `ANTHROPIC_CONFIG_DIR` is set to the configuration directory that holds the profile. Every other credential has to be unset, because each can take precedence over the profile.

```bash
export ANTHROPIC_CONFIG_DIR=/path/to/config-dir
export ANTHROPIC_PROFILE=customer
unset ANTHROPIC_API_KEY ANTHROPIC_AUTH_TOKEN CLAUDE_CODE_OAUTH_TOKEN
```

`CLAUDE_CODE_OAUTH_TOKEN` belongs to Claude Code. Its `apiKeyHelper` setting is another credential to remove, and since it is a setting, the `unset` line doesn't cover it.